**Q: Any way to permit desktop extensions but insist they're signed? Claude Desktop, third-party deployment.**

Claude Desktop on 3P (third-party deployments) gives you one managed-configuration key for each half of that. `isDesktopExtensionEnabled`, called "Allow desktop extensions" in the app, controls whether desktop extensions are permitted. `isDesktopExtensionSignatureRequired`, called "Require signed extensions", is the signature requirement. Both keys belong to the Connectors category, and both also work with the Admin Console. Outside the Admin Console, keys can be delivered by an MDM profile, the local configuration file or a bootstrap server, unless a label on the key's entry says otherwise.